A startup engineer comparing three model families notices that one has no effort setting to draw a line through, that one extra baseline point clutters the chart, and that she has three trials to combine. The eval-audit-and-sweep skill from Anthropic's "Picking the Right Model" workshop settles each case for its sweep plots. Models without an effort axis appear as standalone points, one per thinking state, with their own legend entries; in the skill's early-2026 grid that is Haiku (`claude-haiku-4-5`), which it says has no effort parameter. Redundant baseline cells (a cell is one model-and-parameter combination) are dropped, such as a model's "no thinking, no effort" point when its full effort line is already plotted. Each point is the mean across trials, which are independent repeats of the same task set. Error bars stay off unless the user asks for them.